The anthropic-sdk-typescript repository, home of the Anthropic SDK for TypeScript, is set up for development with two pnpm commands run in order:

```sh
$ pnpm install
$ pnpm build
```

Together they install all the required dependencies and build the output files. The built files are written to the `dist/` directory. These steps come from the repository's CONTRIBUTING.md.